**`page` and `next_page` in List Memories**

`page` is the query parameter and `next_page` the response field that together paginate List Memories, the beta Claude API endpoint for listing a memory store. The first request omits `page`. Each later request passes the previous response's `next_page` string as `page`. Once there are no more results, `next_page` is `null`.

```
GET /v1/memory_stores/{memory_store_id}/memories?page=page_MjAyNS0wNS0xNFQwMDowMDowMFo=
```